# How to fetch one Workspace with the Claude API

Use the Get Workspace endpoint of the Claude API when you know a Workspace's ID and want that Workspace's record from your organization. The method and path are `GET /v1/organizations/workspaces/{workspace_id}`, and each call retrieves a single Workspace.

**Step 1: Have the ID ready.** The endpoint has exactly one path parameter, `workspace_id`. It is a string, and its value is the ID of the Workspace that you want. In the command below it comes from the shell variable `WORKSPACE_ID`.

**Step 2: Have your key ready.** When you call the Claude API directly at `api.anthropic.com`, the request carries an `Authorization: Bearer` header. Here its value comes from the variable `ANTHROPIC_API_KEY`.

**Step 3: Send the request.**

```bash
curl https://api.anthropic.com/v1/organizations/workspaces/$WORKSPACE_ID \
    -H 'anthropic-version: 2026-10-21' \
    -H "Authorization: Bearer $ANTHROPIC_API_KEY"
```

The shell replaces `$WORKSPACE_ID` in the URL, so the ID becomes the last segment of the path.

**Step 4: Read the result.** A successful call answers with status 200 and a `Workspace` object. Anthropic's example of that object has eleven top-level fields:

- `id`
- `archived_at`
- `compartment_id`
- `created_at`
- `data_residency`
- `display_color`
- `external_key_id`
- `name`
- `tags`
- `type`
- `user_profile_id`

A quick check after the call is to look at `id` and `name` and confirm that they belong to the Workspace you meant to look up.